`display_name` is an optional field when creating a custom skill for Claude Managed Agents (beta). The Java and PHP SDKs spell it `displayName`, and C# and Go spell it `DisplayName`. An explicit value can run up to 255 characters and may duplicate another skill's display name in the workspace. When the field is left out, the display name is taken from the `name` field in the skill's `SKILL.md` file.